**Can I reuse the bash-style `ant @completion ... > file` line in PowerShell by swapping in the shell name?**

The PowerShell form differs in three ways. For `ant`, Anthropic's command-line tool for the Claude API, the shell argument is `pwsh`, the `'@completion'` word is wrapped in single quotes, and the output is piped into `Invoke-Expression` to load it:

```powershell
ant '@completion' pwsh | Out-String | Invoke-Expression
```

Making completion persist across sessions takes a separate command, which appends the generated script to your PowerShell profile:

```powershell
ant '@completion' pwsh >> $PROFILE
```

Use the first command to load tab completion right away and the second so that later sessions have it as well.